**Counting words in printed reasoning gives the wrong number**

A developer who wants the cost of Claude's reasoning might measure the text of each thinking block. When the Claude API request used `thinking={"type": "adaptive", "display": "summarized"}`, that text is a summary, and it doesn't reveal the cost. The reliable figures are reported separately with each response. In the Python SDK:

```python
print(response.usage.output_tokens)
if details := response.usage.output_tokens_details:
    print(details.thinking_tokens)
```

Both counts belong to the response's `usage` object.